The old server was brought back up at a ski-resort booking company, and release 0.18.0 refused the database. The operator is puzzled, because the only experiment since the upgrade was one agent run that failed.

In self-hosted Claude Managed Agents, releases 0.18.0 and earlier refuse the migrated database after either of two events:

- An agent has started a dynamic workflow run. A failed run counts.
- All servers have had the `skills.store` setting at the same time. Removing it later doesn't help.

The failed experiment was a dynamic workflow run, so the remaining method is restoring the database backup, which loses everything written since the backup started. The refusal itself left the database unchanged.

A team with no workflow run so far can prevent the first one by setting `workflows.enabled` to `false` now.